**Q: System classified as high-risk in a claude-for-legal AI impact assessment. What happens next?**

A: When a high-risk or equivalent classification applies, the `aia-generation` skill in the AI Governance plugin of Anthropic's claude-for-legal repository tells Claude to take three steps. It flags the classification in the assessment, citing the specific provision and regime. It notes that the AI impact assessment documents the internal review but does not substitute for any formal conformity assessment the regime requires. It also recommends external legal review before deployment in the affected jurisdiction. As with every output of the plugin, the assessment is a draft for attorney review rather than a legal conclusion.